**Q: The alert already stopped firing by the time I looked. I figure the LaunchDarkly plugin's alert skill only works on active alerts, so I'm out of luck?**

Not necessarily. The alert-investigation skill in the LaunchDarkly plugin for Claude investigates observability alerts that are firing now or that fired recently, so a recent one is in scope. It finds the firing, replays the value the alert evaluated, and decides whether the alert is chronic noise or a new problem. You can call it directly as `/launchdarkly:alert-investigation`, following the plugin's `/launchdarkly:<skill-name>` pattern.